Sessions can be left out of a listing even though the request was accepted, if a client of Anthropic's Compliance API resumes with a stale token. The cause is that an older `page` value gets checked again against the retention boundary as it stands now. Finishing each pass through the pages inside 24 hours is the guidance for this endpoint, the local session list.